**Endpoint for daily usage of the new projects experience?**

*Claude Enterprise Analytics API. Path, please. And can I just keep my existing project usage call?*

The path is:

```
GET /v1/organizations/analytics/projects
```

On November 30, 2026, the Claude Enterprise Analytics API began reporting daily usage of the new projects experience at that endpoint, in beta for Claude Enterprise organizations.

Your existing call is not a substitute. The classic project usage endpoint reports classic projects only, so projects from the new experience don't show up in it. If your organization has both kinds and you want a dashboard covering both, keep the classic call for classic projects and add the endpoint above for the new ones.